For a branded frame or a name tag on one person's video, the partner-built Zoom plugin's Layers API example points to the mode that works only on the user's camera feed. It lists personal overlays and branding as the use case for camera mode. A custom layout is a different kind of goal, and the same example assigns it to immersive mode, the Zoom Apps Layers API mode that controls the whole meeting view rather than a single camera.